Two Cowork conversations in a Claude Enterprise export can be labeled differently depending on where they ran. One in Claude Desktop on the user's machine shows `cowork` and an ID starting `clls_`; one in the cloud shows `cowork_remote` and an ID starting `cse_`. The first is a Compliance API local session, a family that also holds `claude_code`, `claude_science`, `claude_in_chrome`, and `office_agents`-prefixed values. The second is a remote session, alongside `claude_tag` and `claude_projects`. The label is the `product_surface` field, which, like the prefixes, does not apply to OpenTelemetry logging.